A gateway, in a Claude Code deployment, is a proxy that an organization operates between Claude Code and a model provider. Individual developers do not hold credentials for the provider. They authenticate to the gateway instead. Because every developer passes through it, the gateway becomes the one location, under the organization's control, where authentication, usage tracking, budgets and audit logging are handled.